A support lead at a software company, Tomás, wants the agent that drafts answers for his team to find material only on the company's own documentation site, not on forums.

The agent is a Managed Agents agent on Amazon Bedrock, defined with the `anthropic_beta_bedrock_agent` resource of the Anthropic Terraform provider. Under `tools.agent_toolset_20260401.configs`, the `web_search` block accepts `allowed_domains`, a list of strings. With it set, web search returns a result only when the result's host is one of the listed domains or a subdomain of one.

```terraform
web_search = {
  allowed_domains = ["docs.example.com"]
}
```

Here, results from `docs.example.com` and its subdomains qualify, and results from other hosts are not returned. Tomás must leave `blocked_domains` out of the same block, because `allowed_domains` cannot be combined with it.